An operations manager named Femi hesitates before letting Claude reach the company drive. The drive has a folder of unreleased product plans that only six people can open, and he pictures an intern asking Claude to summarize it. He starts drafting a plan to move the folder elsewhere.

The boundary he cares about already carries over. In Claude Enterprise, a connector gives Claude access to another application, and when Claude uses one it inherits the member's own permissions from the connected service. If the intern can't open that folder in the drive, Claude working for the intern can't reach it through the connector either. The same holds for a specific file, channel or record in any connected system. The drive's own sharing settings are therefore what Femi should check, since Claude's reach follows what each member can access there.